Deshawn topped up his paid Claude plan with usage credits, purchased separately from the subscription, for a grant-writing sprint at his nonprofit. The sprint ended with credits left over, and his idea was to cancel the subscription or delete the account so that the balance would return to his card.

That workaround fails. Usage credit purchases are non-refundable, and this stays true when a person cancels the subscription or deletes the account. The exceptions are cases of fraud and places where local law gives a refund right for unused credits. Certain account moves also return credits bought directly from Anthropic, such as upgrading to a Team plan in place.

If Deshawn is eligible, he logs in, clicks his initials or name, selects "Help" and "Get help," opens the messenger, and clicks "Send us a message," "Accept" and "Claude Refund Request."